An export from Claude Desktop on third-party (3P) saves a user's data to a zip file for import on a new device, and it has requirements on both ends. Each device needs Claude Desktop 4.23118.0 or later, the same operating system (macOS, Windows or Linux) and the same organization. A device on an earlier version should be updated first; otherwise the export moves only sessions, their output files and project names. Designs and slide decks have a higher requirement of Claude Desktop 18.19841.0 or later on both devices.